**A repository's marketplaces are absent in a Claude Code cloud session**

If you open a repository in an Anthropic-hosted Claude Code cloud session and the plugin marketplaces that the repository declares haven't been added, the cause is the trust step. Marketplaces declared by a repository can be added only through the workspace trust dialog, and that dialog doesn't appear in this kind of session. As a result, the entries the repository keeps under `extraKnownMarketplaces` are left unapplied there.